A normal resumption token from Resumable Messages, the Claude API beta feature for continuing a stopped turn, is bounded in time and in ownership. It expires 24 hours after the response that returned it. Only the organization and workspace that received the token can use it. An `available_on_other_model` token is the exception on lifetime, at 5 minutes. On Amazon Bedrock, the AWS account stands in for the organization and workspace.